A small foundation screens grant applications that arrive as PDFs. In autumn 2024, its developer copied text out of each file and estimated request size by dividing the character count by a guessed number. Both steps were unreliable.

Two Claude API additions on November 1, 2024, addressed them. Token counting let a developer determine the total number of tokens in a Message before sending it to Claude, replacing the guess with a measured count. PDF support let Claude work with the PDFs themselves, but on that date it applied only to the new Claude Sonnet 3.5. If the screener ran on the earlier Claude Sonnet 3.5, the developer had to switch to the new one or wait until November 13, 2024, when PDF support was extended to all Claude Sonnet 3.5 models. Both features dropped their beta header on December 17, 2024.